The claude.com changelog entry for `maxEffortLevel`, titled "Admins can now cap the effort level in Claude Code," is filed under the department IT and admins. For account types it lists three: Team, Enterprise and API. The setting it describes lets admins put an upper limit on the effort level in Claude Code.